**Resumable Messages special cases: SDK, tools, threads and batches**

Resumable Messages (Claude API beta, `resumption-2026-10-08`) continues unfinished turns with a resumption token, and it carries special rules in four settings: the SDK, tools, message threads and the Message Batches API. Threads show what such a rule looks like. A continue request from a paused response that has no token and empty `messages` fails with a 400 `resumption_token_required` error, and a request on a thread can return `thread_` error codes that have their own fixes.